**Briefing: what the ELA reference settles before a lesson is drafted**

The `k12-lesson-plan-creation` skill, one of the agent skills included with Claude for Teachers, builds standards-aligned lesson plans. When the subject is English language arts (ELA), it loads `references/ela.md`, a pedagogy file in the GitHub repository anthropics/k12-teacher-skills. The file has Claude work out several things before it drafts.

**State.** Before asking the teacher anything, Claude is told to scan the conversation for a state signal. A state name counts, as do state-specific codes (TEKS, SOL, OAS, CA-CCSS and others) and a statement such as "I teach in [state]." A detected state is passed as the jurisdiction in the Knowledge Graph standard lookup, and the default standard framework is updated to match.

**Grade band.** The grade level places the lesson in one of four bands, which form the primary structural branch:
- K–2: foundational literacy
- 3–5: transitional comprehension
- 6–8: literary and rhetorical analysis
- 9–12: sophisticated analysis and argument

**Questions.** If key information is missing, Claude asks in priority order: grade level first, then topic or text, then the K–2 lesson type when the standard does not clarify it, and finally state when it cannot be inferred. Everything else is inferred. Three defaults apply silently: a length of 45–60 minutes (45 minutes allowed for K–2), universal access design, and the CCSS standards framework, which a detected state's framework overrides.

**Standards.** The Learning Commons Knowledge Graph is a Claude connector that gives access to academic standards across all 50 states. When it is connected, Claude follows the ELA section of `references/learning-commons-kg.md`. When it is not, Claude proceeds from best knowledge and adds a disclaimer footer.